How tool results are formatted matters when an application handles several tool calls from one Claude API response. There are result-formatting rules, and following them is what keeps those simultaneous calls working. An application that would rather avoid this pattern has the option to turn it off. The behavior in question is named Parallel Tool Use.